"Callback silence or partial feature behavior" is the heading under which the Zoom plugin's troubleshooting guide for the Zoom Meeting SDK on Electron handles callbacks that stay silent and features that work only in part. The guide, found in the anthropics/knowledge-work-plugins repository, advises ensuring that controller callbacks are registered before actions are invoked. It also warns against duplicate singleton initialization in multiple processes, and it tells developers to confirm that the feature is available for the account type and meeting type.